Whether a Zoom bot serves a whole company or a single person determines one choice on the Basic Info page. A personal bot or a tool for an individual user fits the User-managed option. A company-wide bot, a notification app or a helpdesk fits the other option, which the Zoom plugin's Team Chat setup guide in Anthropic's knowledge-work-plugins repository tells builders of most chatbots to choose: the Admin-managed app management type.